`cost-optimize` is the claude-api skill's workflow for lowering what a Claude API application spends. Its sibling, `latency-optimize`, targets a different quantity: the wait per completed task. The two goals often overlap in one project, and when both matter, every results table carries a column for each, so a change is never shown with only its seconds or only its dollars. Agreeing to start the sibling workflow only starts it; that workflow's sign-offs and billed runs each still need their own yes from the user.